Wordsmith's drafting capability was described as "fairly useless" before the legal technology company implemented Claude. After the change, drafting became the most-used feature on the platform, according to Anthropic's case study on Wordsmith. The case study also reports that usage frequency per user doubled within months of the upgrade. Wordsmith builds its platform for in-house legal teams.